**Correcting an architecture sketch of self-hosted Claude Managed Agents**

A developer describes a planned deployment in four sentences. Each one needs an edit.

> "All outbound traffic comes from the server."

Traffic has three origins. The server connects only to a fixed set of destination types. The egress gateway, an optional component, connects to the hosts you list for it and sends them the credential values you store for them. Workers have whatever network access you allow the container, VM, or other sandbox they run in.

> "The server executes the agent's shell commands."

Workers do that. A worker is a program that takes work from the server and runs the agent's shell and file tools in a sandbox, which you operate along with the server and its database. Every command run through a worker has that worker's network access, and the server's destination list doesn't limit it.

> "Web search needs a firewall rule from the server to the sites being searched."

It needs none. Where the inference provider (the service that answers model calls) offers web search and web fetch, the provider runs them. Both tools are off until you turn them on in the server's settings.

> "The server contacts whatever token endpoint an OAuth server names."

Only on hosts in `mcp.allowed_hostnames`. That condition covers the token endpoints named by the OAuth authorization servers you list for workload authorization grants, and also the endpoints that refresh `mcp_oauth` vault credentials. The server's other connections in this group are bounded by your choices too: the MCP servers you allow, the authorization servers you list, and the Git hosts you allow for the repositories that sessions use.